Two colleagues at a marketing agency are wondering whether to take the same Claude Academy course. Tomás is a web developer who asks Claude Code for one change at a time and wants his whole team working in longer, less supervised runs. Lena is a copywriter who has never opened a terminal or used Claude Code.

Claude Code in Action is aimed at Tomás. The course is for developers who already use Claude Code for single prompts and want to move to longer, less supervised, team-wide workflows. It lists two prerequisites: existing single-prompt use of Claude Code, and basic familiarity with Git and the command line. Tomás meets both and can start. Lena meets neither yet, so she would need that groundwork first.